A 3 MB image, a wide banner, or a 4,000-pixel square would each fall outside what a Linked billing (beta) app accepts as its logo. The file needs equal sides measuring between 256 and 2,048 pixels, a size no greater than 2 MB, and JPEG or PNG format. No extra click follows the upload, because the Claude Console stores the logo immediately. Entering the app's homepage does take one more action, pressing **Save changes** on the **Appearance** tab.